A junior developer at a language school has been asked to write tickets for adding Zoom lessons to the school's React Native app. He can picture the screen opening but is unsure what comes before and after it.

According to the "React Native Meeting Embed" guide in the partner-built Zoom plugin for Claude (repository anthropics/knowledge-work-plugins), the typical flow has four steps:

1. The backend issues an SDK JWT, a token for the mobile client.
2. The app initializes the Zoom Meeting SDK with `initSDK`.
3. The app joins as an attendee with `joinMeeting`, or starts as host with `startMeeting` and a second token, the ZAK.
4. The app handles the meeting lifecycle and calls `cleanup` during teardown.

His ticket list therefore begins on the server, since the first step belongs to the backend. It ends with a ticket for lifecycle handling and the `cleanup` call.